Before any artboard, meaning a single printed page, is written to a lesson's Design canvas, three settings go in: every artboard listed in order, a canvas page named for each document, and the page shown on opening. Only then are the artboards added, a document at a time in a single batch, onto the matching canvas page. This settings-first sequence is what the `k12-lesson-differentiation` skill in Anthropic's k12-teacher-skills repository asks of Claude.